Per-case scores, prompts and individual test cases would crowd a conversation if each were pasted into it. When the `claude-api` skill builds an eval for a Claude app through `/claude-api build-eval`, the preferred chat update is therefore short: a single headline line and a file path, plus at most a case or two that deserve early attention. The path leads to `report.html`, the place to inspect those details.